A volunteer at a community theatre, Tomás, is writing a script to keep track of edits in the production team's shared drive. He knows that Google Drive can report what changed after a given point, but on the very first run he has no such point to start from.

The Google Drive API v3 supplies one through `GET /changes/startPageToken`. According to the endpoint reference in the google-drive plugin of anthropics/claude-tag-plugins, this call returns the initial cursor for the changes feed, which is the log of modifications visible to the user. The call accepts two parameters, `driveId` and `supportsAllDrives`, and Tomás passes both for the shared drive:

```bash
curl -sS "https://www.googleapis.com/drive/v3/changes/startPageToken?driveId=DRIVE_ID&supportsAllDrives=true" \
  -H "Authorization: Bearer ${GOOGLE_ACCESS_TOKEN}"
```

He then hands that cursor to `GET /changes` as its `pageToken` parameter.